Sending at 720p, using a virtual background and showing gallery view have one requirement in common when a Zoom Meeting SDK or Video SDK is embedded on the web. The Zoom plugin for Claude, in its Web SDK Embedding guide, states that each of the three depends on SharedArrayBuffer.